**Renaming a Claude Code plugin a second time**

A plugin went from `formatter` to `code-formatter` and now needs yet another name. The maintainer leaves the original `"formatter": "code-formatter"` line untouched and adds a new line mapping `code-formatter` to the latest name. Claude Code starts at the oldest name and walks the chain forward, which is why earlier links are neither edited nor deleted, even once all users have moved. This is what treating the `renames` map in `marketplace.json` as append-only history means.